A user who presses to go ahead despite mismatched drawing revisions, or despite restricted technical data, is not supposed to get the block softened into a caution. Those two conditions stop the preparation of a supplier quote package, whereas other gaps are simply reported as missing. The rule is written in `hard-stops.md`, a reference file of the `supplier-quote-request` skill in the Claude for Manufacturing plugin, published in anthropics/claude-plugins-official.